The category table in `shared/connector-neutrality.md`, part of Anthropic's small-business plugin, names the peer connectors for customer and productivity work. CRM has HubSpot, Monday.com, Salesforce and Zoho CRM. Lead data and enrichment has Apollo and Clay. Mail has Gmail and Microsoft 365, while files has Google Drive and Microsoft 365. Two categories list a single connector: calendar has Google Calendar and support has Zoho Desk. Connectors that share a category are treated as peers, with none ranked above another.